Do you want a session's events as they happen, or only when you ask for them? Claude Managed Agents supports both in TypeScript, through the SDK's beta namespace. Reacting live, such as answering tool calls while the agent works, calls for an async iteration over `client.beta.sessions.events.stream(session.id)`. Checking in from time to time is polling, done with `client.beta.sessions.events.list(session.id)`.

```typescript
const polled = await client.beta.sessions.events.list(session.id);
for (const event of polled.data) {
  console.log(`${event.type}: ${event.id}`);
}

const live = await client.beta.sessions.events.stream(session.id);
for await (const event of live) {
  console.log(event.type);
}
```